**When a claude.ai subscription runs out of included usage in a TypeScript Agent SDK session**

A session running on a claude.ai subscription can be rejected because the included usage is used up, and in that case buying usage credits is what lets it proceed; until the user does so, it stays blocked. On Claude Code v2.1.181 or later, the TypeScript Agent SDK marks this kind of rejection so that an app can separate it from other rate-limit events. The marker is on `SDKRateLimitEvent` (`type: "rate_limit_event"`), where `rate_limit_info.errorCode` equals `"credits_required"`.

```typescript
const needsCredits =
  message.type === "rate_limit_event" &&
  message.rate_limit_info.errorCode === "credits_required";
```